Suppose an agent reads a single chart and none of its other sessions has run for more than 5 minutes. Expect about $0.12 USD above Anthropic's Chartography per-chart figure with Claude Fable 5.1, or about $0.03 USD above it with Claude Opus 5 or Claude Opus 5.5. The reported figures omit sandbox time (under 1% added in the August 2026 runs) and assume that the first request reads the shared system prompt and tools from the cache, as a Claude Managed Agents session does after a recent session of the same agent.